`result`, `structured_output` and `deferred_tool_use` belong only to the success arm (`subtype: "success"`) of `SDKResultMessage`, the final result message in the TypeScript Agent SDK. Of these, `result` is a required string and the other two are optional. The error arm has its own pair instead: a required `errors` array of strings and an optional `startup_failure_reason`.

```typescript
// success arm only
result: string;
structured_output?: unknown;
deferred_tool_use?: { id: string; name: string; input: Record<string, unknown> };

// error arm only
errors: string[];
startup_failure_reason?: SDKStartupFailureReason;
```